An engineer writing a speech-rehearsal teleprompter reads Claude's live output with a hand-built parser and has been guessing, from pauses, when a response begins and ends. The guesses are unnecessary, because a streamed Claude Messages API response (a request with `"stream": true`) follows a fixed event order:

1. `message_start` comes first, holding a `Message` object whose `content` is still empty.
2. Each content block follows as `content_block_start`, any number of `content_block_delta` events, and `content_block_stop`.
3. One or more `message_delta` events report top-level changes to the final `Message`.
4. `message_stop` closes the stream.

The teleprompter can clear its screen on `message_start`, append words as `content_block_delta` events arrive, and mark the script as finished on `message_stop`. It should allow for zero deltas in a block and for more than one `message_delta`.